# Decision guide: may a skill read another matter's files?

The employment-legal plugin from Anthropic's claude-for-legal repository keeps each client engagement, or matter, in a separate folder under `matters/`. Its matter-workspace skill sets out when a skill working in matter A may open files that belong to matter B.

**1. Is the `Cross-matter context:` flag in the practice-level CLAUDE.md `off`?**
This is the default. With the flag `off`, a skill working in matter A "never reads" files in `matters/B/` for any other `B`. The skill describes this as "the confidentiality guarantee the setting exists to provide." The answer is no.

**2. Is the flag `on`, with no request from the user for a cross-matter view?**
Only the active matter is loaded. Turning the flag on does not change that default.

**3. Is the flag `on`, and has the user explicitly asked?**
A skill may then read across matter folders. The example request given is "compare our position on liability caps across the last five vendor matters".

**4. Is a matter marked heightened or clean-team?**
Its `matter.md` has a "Notes on confidentiality" section. There the matter records the reason for its level, who may see its files, and whether cross-matter context is permissible even when the flag is globally on.

**Who judges whether cross-matter reading is appropriate?**
The matter-workspace skill does not make that call: it reads the flag and obeys it. Its role in writing is equally narrow. It does not auto-route outputs; it tells the substantive skill which folder is active, and that skill decides where to write.